Fewer initialization handshakes when Claude.ai connects to MCP servers, meaning servers that use the Model Context Protocol: Anthropic described that reduction as already made in an announcement that had not yet cleared review, since its status line read "Draft - needs comms review". The text sits in the drafts folder of the anthropics/claude-ai-mcp repository on GitHub under the title "Reduced MCP session initialization overhead".